SDK clients and cURL commands need no new base URL after a VPC connects to Claude Platform on AWS over AWS PrivateLink, provided the interface endpoint has private DNS enabled. Inside the VPC, the usual host then resolves to the interface endpoint, since `aws-external-anthropic.{region}.api.aws` is the service's private DNS name. Don't confuse that host with `com.amazonaws.{region}.aws-external-anthropic`, the endpoint service name used when creating the endpoint.